Seeing both the overall movement of assets and the transactions underneath it takes two exports in TRES Finance. The detail comes from the Transaction Ledger, the basic transaction list with sender, receiver, amount and chain. The summary comes from a report that contains no individual transaction dates, namely Asset Roll Forward. Claude is told to recommend exporting the pair in this situation by the tres-report-advisor skill, which ships in the TRES Finance plugin for Claude Code.